# Questions about file edits in Claude Code 2.1.160

Claude Code 2.1.160, released on June 2, 2026, changed what had to happen before certain files could be written or edited.

**Why did Claude Code start asking before touching my shell startup files?**
Version 2.1.160 added a prompt before writes to `.zshenv`, `.zlogin` and `.bash_login`, and before writes to `~/.config/git/`. The stated reason was that such writes could otherwise lead to unintended command execution.

**I use `acceptEdits` mode. Why did I get a prompt for `.npmrc`?**
The same release made `acceptEdits` mode stop and ask before writing build-tool config files that grant code execution. The examples given were `.npmrc`, `.yarnrc*`, `bunfig.toml`, `.bazelrc`, `.pre-commit-config.yaml` and `.devcontainer/`, and the list was not exhaustive.

**Did anything become less strict?**
The read-before-edit check did. That check requires a file to have been viewed before the Edit tool changes it. From 2.1.160, a `grep`, `egrep` or `fgrep` command on a single file satisfied it, so no separate Read was needed afterward. A command such as this one qualified:

```
grep timeout src/server.js
```

**Did every search count as a read?**
The change covered single-file commands using those three programs. It was not described as applying to searches across several files.